Claude Fable 5.2, Mythos 5.2, Opus 5.6 and Sonnet 5.6 have the progress updates beta on Amazon Bedrock (bedrock-runtime), but they aren't on the shorter list for the other Bedrock option. That list, for displaying Claude's status notes between tool calls, holds only Claude Sonnet 5.5, Opus 5.5, Fable 5, Fable 5.1 and Mythos 5.1. It belongs to the platform named simply Amazon Bedrock.